**Our backup job drops a manifest file in every bucket. OK for the EFS one?**

*It's tiny, and it also renames old objects into an archive folder.*

Exclude that bucket from the job. A customer-owned bucket used for Enterprise Frontier Safeguards (EFS, in beta) shouldn't receive your own files, whatever their size, and its existing contents should stay as they are, which rules out the renaming too. There is a single exception. If the bucket receives Safety Cases, which people at your organization review, your team may write its response files there. A bucket that doesn't receive Safety Cases should get no writes from your team at all.